A two-person startup wrote its own functions for taking screenshots and clicking, and gave those to Claude as tools. One founder has heard that Anthropic screens for malicious on-screen instructions and assumes their product is covered.

As of Anthropic's May 13, 2026 article "Best practices for computer and browser use with Claude", it was not. The built-in prompt injection classifiers, which evaluate screenshots and other content for adversarial instructions, ran on requests that used the official `computer_20251124` tool type. They did not run on requests that used custom tool definitions, such as a developer's own screenshot and click tools.

Anthropic said it was actively exploring how to extend the protection to custom computer use and browser use implementations. It invited interested developers to fill out its Prompt Injection Classifiers Interest Form and said it would follow up as the capability became available. The founders can submit that form.